The one-line update instruction is a single sentence for the Claude Fable 5.2 system prompt:

```text
Every few tool calls, give the user a one-line update on where things stand.
```

It replaces the harness silence reminder, a system message appended mid-turn after several quiet tool-calling steps, in two situations: the harness cannot add that reminder, or the platform lacks mid-conversation system messages. When Anthropic tested it on workflow automation tasks, it eliminated most of the long silent stretches.